**`403` in project tags: with a code and without one**

Status `403` from the Claude Admin API's project tags endpoints (beta) has two readings, and `error.details.error_code` separates them.

| `error_code` | Cause |
| --- | --- |
| `ip_not_in_allowed_range` | The request came from outside the organization's IP allowlist. Send it from an allowed address. |
| None | The Admin API key lacks the scope that the request needs. |

Look for the code first, since one case concerns the sender's address and the other concerns the key.